In Claude Managed Agents, three related terms describe multi-agent programs. A workflow is a program, written by an agent, that runs many agents and combines what they return. A workflow run is one execution of such a program. Dynamic workflows, a beta feature, is the capability that lets an agent write workflows and start runs. The terms separate the program (workflow), its execution (workflow run), and the feature that makes both possible (dynamic workflows).